**Q: My coordinator agent fans out to several subagent threads. Can I give each thread its own spending limit?**

No. In Claude Managed Agents (beta), a multiagent session has exactly one session budget, the hard spend ceiling you attach when creating the session, and every thread draws on it. Per-thread caps don't exist.

The threads aren't all priced alike, though. Each thread's consumption is priced at the public list rates of the model that actually served it. If the agent consults an advisor, those consultations count against the same shared budget at the advisor model's rates. Size the session's `max_list_cost` for the combined spend of all the threads plus any advisor use.